**Q: I've built plenty of OAuth flows. I figured that setting the scope is what tells `auth.claude.com` my pushed authorization request is for Linked billing. Is anything else involved?**

Yes, two additional fields. `connection_type` and `connection_auth_target` are what mark the request as a Linked billing request, and they take these values:

```json
{
  "connection_type": "organization_shared",
  "connection_auth_target": "platform"
}
```

Include both in the JSON body that your back end posts to `https://auth.claude.com/v1/oauth/par`, alongside the `billing:attribution` scope, the customer's `user_profile_id`, and the other approval details. Linked billing, which charges Claude API requests to a customer's Claude organization, is part of the Claude Platform OAuth beta, where parameters can change.